After a `deployment_run.failed` webhook, Claude Managed Agents has a scheduled run that did not create a session. Fetch the deployment run to read `error.type` and `error.message`. Whether the deployment also pauses depends on the error. Non-recoverable errors (an archived subagent, or an archived or missing environment) pause it automatically and fire `deployment.paused`. Recoverable failures, rate limits included, do not auto-pause the deployment.